If a Model Context Protocol (MCP) server offers no Protected Resource Metadata (PRM) and the root-based lookup at `/.well-known/oauth-authorization-server` fails too, the Claude.ai client uses fixed paths: `/authorize` for authorization, `/token` for tokens and `/register` for registration. Each is built on the server's origin, so the example server `https://mcp.example.com/v1/mcp` yields `https://mcp.example.com/authorize`, without `/v1/mcp`. Anthropic's draft announcement in anthropics/claude-ai-mcp calls these the default endpoint conventions and links them to the 2025-03-26 MCP authorization specification.